**Fixing `An npm plugin source must name a registry package`**

This Claude Code error points to a problem in the marketplace entry, the plugin's listing in the catalog it installs from, so only the marketplace's owner can resolve it. The owner has two options. One is to set `package` to a value the `npm` source accepts: a registry package (`name` or `name@version`) or a link to a tarball file. The other is to convert the entry to a `github`, `url`, or `git-subdir` source. Anyone who merely installs the plugin should send the message to the owner.